Claude Desktop on 3P covers using the Claude desktop app with something other than a claude.ai subscription or an organization's SSO sign-in. The alternatives it includes are a Claude API key, Amazon Bedrock, Google Cloud's Agent Platform, Microsoft Foundry, and an LLM gateway. It is where users of the Linux app (beta) turn when they want one of these in place of the standard sign-in.